**Anthropic's egress IP range and VPC Service Controls for BigQuery**

Anthropic's published egress IP range does not help the Claude Tag BigQuery connector through a VPC Service Controls perimeter. With the range allowlisted in an access level, Claude's queries still fail, because they reach the perimeter from inside Google Cloud and not from that range. The perimeter sees a Google Cloud project that Anthropic owns as the source. That project can change without notice, so do not admit it by its number. Add an ingress rule that admits Claude's service account instead.